Issuer, audience, subject and timestamps all line up, yet a vineyard's harvest-report generator still gets `401` when it trades its identity token for Claude API access. What remains is whether Anthropic has the right public keys.

In Workload Identity Federation (WIF), the final manual check for a failed exchange is reachability of the JWKS, the issuer's public key set. The test depends on the issuer's `jwks.type`:

- `discovery`: fetch `<jwks.discovery_base or issuer_url>/.well-known/openid-configuration` over public HTTPS on port 443, and confirm that its `jwks_uri` resolves.
- `explicit_url`: fetch the JWKS URL directly.
- `inline`: confirm that the signing key has not rotated since the keys were registered.

With `discovery` or `explicit_url`, timing is another possible cause. An issuer that rotated its key and signed with it immediately can see failures for up to a minute while Anthropic's JWKS cache refreshes.